A single approval from a member with the Admin or Billing role is what connects an organization's Claude billing to a partner's product. The steps begin inside the partner's product, where the customer picks the option to link its Claude organization. Signing in to Claude comes next, followed by an optional monthly spend limit and then the approval itself. Completing these steps turns on linked billing, which Anthropic offers in beta.